**Writing my first agent loop in Ruby with Claude. What checks go around the caching step, and what makes the loop stop?**

With the Ruby SDK's tool runner (beta), take the newest message and confirm three things: it exists, its role is `:user`, and its content is an array. Then mark each `tool_result` block for prompt caching. Here `runner` comes from `client.beta.messages.tool_runner`:

```ruby
loop do
  message = runner.next_message
  break unless message

  tool_results_message = runner.params[:messages].last

  if tool_results_message && tool_results_message[:role] == :user && tool_results_message[:content].is_a?(Array)
    tool_results_message[:content].each do |block|
      if block[:type] == :tool_result
        block[:cache_control] = {type: "ephemeral"}
      end
    end
  end

  break if message.stop_reason != :tool_use
end
```

Two exits end the loop: `runner.next_message` returning nothing, and a `stop_reason` other than `:tool_use`. Note that the role and block type are compared as symbols, while `"ephemeral"` is a string.